The words of a Claude API reply are found inside a content block when the Anthropic PHP SDK returns a message. After `$message = $client->messages->create(...)`, search the `content` blocks by class and echo the `text` of the match, using `?->` in case the search finds nothing:

```php
$textBlock = array_find($message->content, static fn ($block): bool => $block instanceof \Anthropic\Messages\TextBlock);
echo $textBlock?->text;
```

The class being searched for is `\Anthropic\Messages\TextBlock`.